"It's only one workspace, so it shouldn't touch anything else," says a developer at a courier firm, planning to add safeguards to a route-notes assistant. The firm also has two other organizations tied to the same company profile at portal.anthropic.com.

The assumption is wrong for Enterprise Frontier Safeguards (EFS), a beta on Claude Platform. EFS itself is turned on per workspace, but accepting its terms reaches further. Acceptance turns on the Compliance API, which starts recording activity, for the whole organization and for any other eligible organization linked to its Verification Portal profile. An organization linked to that profile after acceptance can get the Compliance API too. Before an Organization Admin clicks **Accept terms**, the firm should check which organizations are linked and tell their owners.